**Q: Too many leads, one phone. How do I get Claude to tell me who to call today?**

Run `/call-list` from the Small Business plugin for Claude (Pro, Max, Ultra, Team, or Enterprise plan). It picks the top leads to call today and writes a call card with talking points for each.

Behind it is the `lead-triage` skill, which `/call-list` runs. That skill scores your leads on three measures, engagement, fit and urgency, and writes call cards with talking points for the top ones. Both `/call-list` and `lead-triage` use the same default tools: Apollo, Clay, Gmail, Google Calendar and HubSpot.